A management consultant will be storing client project notes in a new project tool. The vendor's contract says it may use whatever customers upload to make its products better, and he is unsure whether to object.

In the SaaS example for the contract-review skill in Anthropic's Small Business plugin, this is a yellow flag, meaning negotiate if possible. The clause grants the vendor a "non-exclusive, worldwide license to use, process, and analyze Customer Data to improve Vendor's products and services." The example's concern is that the license can cover client project data and may conflict with the customer's client confidentiality obligations.

It recommends restricting the license to aggregated, anonymized usage, with this suggested wording:

> "...limited to aggregated, de-identified data and expressly excluding any Customer Data that identifies Customer's clients or projects."